The Clarify plugin for Claude gives conversational access to the Clarify CRM (customer relationship management) system. According to its Claude marketplace listing, users can retrieve, create and update records, analyze their pipeline and generate insights, all through conversation. The listing also names four kinds of data that can be queried without switching apps: deals, companies, people and meetings.